An inspector may reject a part for which nobody can locate the governing requirement. In that case the nonconformance report (NCR) should show a blocking flag and a list of everything that was searched. A plausible-sounding requirement made up to fill the gap is not allowed. Claude is given this instruction by `ncr-writeup`, the NCR-writing skill in the Claude for Manufacturing plugin, and it applies when the requirement genuinely cannot be found.